**Which flag for MCP Inspector CLI in CI? No browser, no prompts.**

Use `--stored-auth-only`:

```bash
mcp-inspector --cli "$URL" --transport http --stored-auth-only --method tools/list
```

With this flag the MCP Inspector CLI never starts interactive OAuth and never opens a browser. It also never starts step-up, which is the re-authorization for extra scopes that follows a `403 insufficient_scope` response. If the token store shared by the Inspector's web, CLI and TUI clients holds a token, the CLI uses it. If there is no token, the command fails immediately. The flag cannot obtain a first login for you, so the token has to be in the store before the job runs.